**Zoom dashboard webinar scopes**

`dashboard:read:list_webinars` is the granular OAuth scope for the Zoom dashboard endpoint List webinars, according to the scopes reference in the partner-built Zoom plugin in Anthropic's knowledge-work-plugins repository. The same reference assigns `dashboard:read:webinar` to Get webinar details, `dashboard:read:list_webinar_participants` to Get webinar participants, and `dashboard:read:webinar_sharing` to Get webinar sharing/recording details. Every one of the four is listed with an `:admin` form and a `:master` form, for example `dashboard:read:webinar:master`.